Aptus.AI - NextOS is a Claude marketplace plugin for legal research, and the case law it covers is that of Italy and the Court of Justice of the EU. This is narrower than its coverage of legislation and regulatory sources, which its listing extends to further jurisdictions such as France, the UK and the US.